Two questions settle the conditional part of the environment before the setup component is re-run to rotate an MCP tunnel token on Claude Platform (research preview, Docker Compose, programmatic access). First, is the Workload Identity Federation rule scoped to a workspace? If so, export `ANTHROPIC_WORKSPACE_ID` with its `wrkspc_...` value. Second, did the install set a tunnel ID? Only in that case do you export the `tnl_...` value as `TUNNEL_ID`.